Finding out how far two plant systems' clocks really differ takes a measurement, since a declared configuration reflects only somebody's belief. Claude for Manufacturing gets that measurement by taking one event that both systems recorded, cross-correlating the records and reporting the difference as the observed clock skew. The `onboarding` skill performs this as its offset self-check, and the `root-cause-capa` reference values the result because it shows how the clocks actually behaved.